`/usage` is a Claude Code command that breaks down recent usage by skills, subagents, and MCPs. The June 30, 2026 article "Loop engineering: Getting started with loops" names it as one way to review usage when running loops, which the Claude Code team defines as agents repeating cycles of work until a stop condition is met.

```
/usage
```